**Q: Prerequisites for workload authorization grants on self-hosted Claude Managed Agents? We have several servers, and I'd hoped to reuse the signing key from another deployment.**

Reusing the key is out: this beta feature, which gets each agent an OAuth access token, needs an issuer and signing key that no other deployment uses. The other requirements are these:

- Every server runs the latest release.
- You have an authorization server that fits the feature, or the open-source server Keycloak, which takes extra setup.
- You have an API client that points at your own server.
- The MCP server uses the streamable HTTP transport, at an `https` URL with no query and no `%`.

Have all of them in place before you begin the operator setup.